**Our Claude Enterprise plugin just follows its marketplace's default availability. If I mark it `not_available` org-wide, how do I get back to the default later? And does that block it absolutely everywhere?**

Setting the organization-wide installation setting to `not_available` through the Plugins API gives the organization-owned plugin a setting of its own, so it stops inheriting the marketplace default. Remove that organization-wide setting later, using `DELETE /v1/organizations/plugins/{plugin_id}/installation_settings/{target}`, and the plugin goes back to the default.

It does not block the plugin everywhere. Group settings override the organization-wide value for their members, so they must be removed or set to `not_available` too. Even after both steps, a plugin that is already in a Claude Tag Bundle is not stopped from loading there.